# Incident review: an agent that kept uploading its whole conversation

**Setup.** A coding agent on the Claude API ran Claude Sonnet 5.6 through the SDK thread helper. It used message threads (beta, header `message-threads-2026-08-12`), which hold the conversation on the server so that later turns send only new messages. Every request included `fallbacks`, the parameter for server-side fallback.

**Symptom.** Midway through a session, requests became large again, and each one was a create request.

**Cause.** A fallback model answered one turn. A thread is tied to a single model, so the response arrived normally but was never stored, and its `id` could not be continued. The helper rebuilt the conversation in a create request with `model`, `fallbacks`, and all other parameters unchanged. Such a thread is stored only when the requested model answers, and this request fell back as well.

That second fallback started sticky routing. A continue request neither starts nor uses it, but a create request or a request without `thread` that falls back does start it. For about an hour, later create requests for the same conversation that include `fallbacks` might skip the requested model and go directly to the fallback model. None of those turns are stored, and every answered one resets the hour. (Organizations or workspaces with zero data retention or customer-managed encryption keys are not subject to sticky routing.)

**Fix.** The team moved the session onto the fallback model. They copied `model` from the `fallback_message` entry in `usage.iterations`, dropped `fallbacks`, kept the `server-side-fallback-2026-07-01` header, and created a new helper and thread. The API stores a thread built this way immediately, and the thread remains on that model.

**Caution.** The fallback attempt might have used settings other than the ones sent, so parameters carried over from the first request can be rejected.